**Q: Support ticket from our platform team: "Claude federation returns `Authentication failed`, so the token must be expired." Can we conclude that from the message?**

You can't. When a Workload Identity Federation exchange at `POST /v1/oauth/token` denies an assertion (the identity provider's JWT), the result is a `401` `authentication_error` whose message is always `Authentication failed`. An expired token, a mismatched issuer, a signature failure and unmatched claims all produce that same text. The opacity is intentional, because distinguishable errors would let a caller probe rule configuration.

The actual deny reason is recorded on the attempt's entry in the Claude Console's authentication history, with values such as `match_subject_prefix` or `jti_reused`. A `401` with no matching entry usually means Anthropic did not recognize the `federation_rule_id`.